**Your bucket isn't the only copy of safety correspondence**

While drawing a data-flow map for a code-review bot, a developer marks the company's cloud bucket as the single place where safety exchanges with Anthropic exist. Her reasoning is that the company chose to have them delivered to its own storage.

The map needs a second entry. In Enterprise Frontier Safeguards (EFS, in beta), these exchanges are Safety Correspondence: Safety Cases, Safety Notices and the customer's Safety Case Responses. No matter where Safety Cases are delivered, Anthropic also keeps a record of Safety Correspondence, and authorized Anthropic personnel can read that record.

The record has a clear limit: it doesn't contain prompts or responses. On her map, she should add an Anthropic-held record next to the bucket, label its readers as authorized Anthropic personnel, and note that the bot's prompts and review comments from Claude aren't part of it.